According to the QuickDesign skill, an edit-style prompt for `nano-banana-2`, one that modifies the avatar photo `@Image1` rather than rendering a new frame, usually still works for a complete pose change such as sitting to standing. Its example is:

```
Edit @Image1 to change her pose from sitting to standing in the same room
```

The skill keeps compose-style, which generates a fresh image from the references, as a fallback for one case: a pose change so dramatic that preserving the original pixels isn't possible anyway.